**Questions and answers on originals, duplicates and delivery in `data-consolidate`**

These answers describe the instructions that the `data-consolidate` skill in Anthropic's Claude for Manufacturing plugin gives Claude when it joins plant data.

*Can an approved fix be reversed?* Yes. Original values are stored unchanged in the `_verbatim` columns. After applying fixes, Claude lists each class applied with its count and points to those columns, so any of it can be undone.

*Can a record still be found by the number the MES prints?* The data quality report proves this by example. It runs three lookups against the `_verbatim` columns, one for a format-drift spelling, one for a revision-suffix spelling and one for a case-and-whitespace spelling, each finding its source row.

*What if only one system was read?* Then no second spelling exists. Instead of inventing an example, the report states "not applicable: single-source run" for the lookups and for mismatch classes 2 to 5.

*Will the skill choose between two rows with the same key?* Never. Duplicate keys have no automatic fix; both rows are shown, the user says which is real, and the rows are not summed. Orphan records and genuine one-sided records are likewise treated as questions and reported with the evidence bearing on which explanation fits.

*Can the documents be delivered only as files?* No. Every document is printed in full in the reply, because one that exists only on disk has been neither seen nor checked. A Word or Excel copy may be saved as well, though not a `.txt` file. A record handed to another skill is saved and summarised, never pasted as raw YAML.

*Whose name goes on an approval?* Claude asks for the name and does not take it from the account.